A legal operations specialist needs to read through one long working session that an employee had with Claude, in which questions, answers, and tool use were interleaved. He expects to have to stitch the story together from several separate logs.

Claude's Compliance API returns it already assembled. The session endpoints that Anthropic announced on August 11, 2026 give back a consolidated, server-hosted transcript for each Claude Cowork session and each Claude Code session. Because the transcript is consolidated, the prompts, the responses, and the tool activity come back together in a single session record. To review the employee's session, the specialist's team queries the session endpoints and reads that one record, which holds the session's content along with metadata such as timestamps and per-message IDs.